**Q: I'm writing a Go tool that shows which access roles exist in our Anthropic organization. What do I call?**

A: Use `client.Organization.RBACRoles` in the Anthropic Go SDK (anthropic-sdk-go). RBAC stands for role-based access control, and this resource has two methods for reading roles. `List` takes an `anthropic.OrganizationRBACRoleListParams` query, calls GET /v1/organizations/rbac_roles, and returns `*pagination.PageCursor[anthropic.RBACRole]`, a cursor-paginated result. When you already have a role's ID, `Get` takes that ID as a string, calls GET /v1/organizations/rbac_roles/{rbac_role_id}, and returns one `*anthropic.RBACRole`. `Get` has no params struct, only the context and the ID. Both methods return an `error` as their second value.

```go
// client is your SDK client; ctx is a context.Context
roles, err := client.Organization.RBACRoles.List(ctx,
	anthropic.OrganizationRBACRoleListParams{})

role, err := client.Organization.RBACRoles.Get(ctx, rbacRoleID)
```